Passing tests are not enough for a QA analyst who reviews AI-written fixes. He wants to know what was checked on the real page and what was not. Anthropic's case study on Firecrawl describes a case where Claude made that distinction. On September 15, working through Claude Tag, Anthropic's agent for team channels, Claude opened a pull request for a layout bug in which divider lines spilled into Firecrawl's navigation. The live page sat behind a login, so Claude reported that it had checked the layout on an isolated copy. That report told Firecrawl cofounder Eric Ciarla what was still unverified before he reviewed and merged the pull request.